The crisis helplines and the Koko safety plan that Claude points to are both free to use. The helplines connect a person with trained responders, and the safety plan is a short personal plan for getting through hard moments. One caveat applies: a carrier's standard phone or texting rates, as well as data usage, may still be charged, even though the service itself costs nothing.